Saving time and cost in a multi-agent run on Claude Fable 5 starts with helper agents that persist. When a helper carries its context from one subtask into the next, cache reads produce the savings, and the slowest helper does not become a bottleneck. Such helpers are called long-lived subagents. Alongside them, the agent that assigns the work, the orchestrator, should prefer to exchange messages asynchronously instead of blocking until each one comes back.